Olu, a platform engineer, has a ticket saying that SSH sessions from Claude Desktop on one server warn that the company's sandbox policy isn't fully applied. He knows the server carries its own Claude Code managed settings and wants both sets of rules to work together.

The warning is the `overridden` sandbox status, which means the host's managed settings replace the Claude Desktop policy, turn the sandbox off, or loosen it. The repair happens on the host. In its Claude Code managed settings, Olu sets `parentSettingsBehavior` to `"merge"`. He then removes any `sandbox` values that conflict with the policy, because under `"merge"` the host's own values still win where the two differ.

Hosts where a policy helper supplies those settings need a different step. In that case, Olu adds the policy's sandbox settings to what the helper returns instead.